**Decision Guide: Matching a Question to a Realize Plugin Component**

Users of the Realize Plugin, which is listed on claude.com in the Claude plugin marketplace, work in natural language. Through the Realize remote MCP that powers it, the plugin can run campaign queries, fetch performance reports, and create or update campaigns, ad items and conversion rules. This guide sorts three kinds of question by the component that the plugin's listing assigns to them.

**Is it a question in everyday words about Realize data?**
If the topic is campaigns, accounts, conversion tracking or performance data, `realize-analyst` applies. Its role is routing: it sends the request to whichever Realize MCP tool or tools suit it.

**Is it a question about which options exist, or a search for an ID?**
If the user is asking "what X is available", or needs an opaque ID, `discovery` applies. It can look up six kinds of thing:

- targeting metadata
- audiences
- publishers
- conversion rules
- time zones
- CTA (call to action) types

**Is it a doubt about whether conversions are being recorded?**
If the worry concerns the Taboola Pixel on an advertiser's site, `diagnose-tracking` applies. It determines whether the pixel has been installed correctly, whether it is actually firing, and whether it feeds conversions into Realize. It then routes the fix.

Questions about conversions can lead to different branches. Asking which conversion rules are available is a lookup for `discovery`, whereas asking whether the pixel is sending conversions to Realize calls for a diagnosis by `diagnose-tracking`.